Replies from Claude Code keep breaking off partway for engineers at a shipping firm. Tunde, who runs the network, traces it to the office proxy, which cuts off compressed responses while letting uncompressed ones through. Replacing the proxy is months away.

Claude Code 2.1.331 (November 23, 2026) added an environment variable for this case: `CLAUDE_CODE_DISABLE_RESPONSE_COMPRESSION`. It makes Claude Code ask for uncompressed model responses, so the proxy has no compressed response to cut off. Tunde can set it in the environment of the machines behind that proxy once `claude --version` shows 2.1.331 or later.

The release came with a warning: the variable was not yet advised for self-hosted runners or for Remote Control. Tunde should leave it off any machine used in either of those ways.